**Tool runner or manual loop for Claude tool use in Java: how do I decide?**

Ask whether you need custom control over how your tools get executed. If you don't, pick the tool runner in the Anthropic Java SDK: it runs your tools and sends their results to Claude for you.

If you do need that control, write the loop by hand on the beta Messages API. You then take on each step: call `client.beta().messages().create(...)`, check whether the stop reason is `BetaStopReason.TOOL_USE`, parse each call with `BetaToolUseBlock.input(Class<T>)`, run the tool, return its output through `contentAsJson(Object)`, add Claude's response and the results to the conversation, and repeat until Claude stops asking for tools.